**IM Chat tag, Zoom Team Chat API**

IM Chat is a tag (operation group) in the Zoom Team Chat API that contains exactly one operation. That operation sends IM messages, uses the POST method, and has the all-lowercase operation ID `sendimmessages`. The Zoom plugin in anthropics/knowledge-work-plugins lists it in its `team-chat.md` reference, which mirrors Zoom's official API Hub OpenAPI document.

```
POST https://api.zoom.us/v2/im/users/me/chat/messages
```